`inference_data_privacy` is the field on `POST /v1/organizations/workspaces` and `POST /v1/organizations/workspaces/{workspace_id}` that sets a workspace's External Storage or human review in the Claude Admin API. A Console Admin API key can't make this change, since the key isn't linked to a user or service account, and the Claude Console setting **Allow API keys to perform sensitive actions** doesn't lift the restriction. An access token with the `org:admin` scope can send it.